**Code review: a first Claude API call with the Anthropic Java SDK**

The submitted code asks the model `claude-opus-5-6` a question. The author noted that the team's API key is not scoped to one workspace.

```java
AnthropicClient client = AnthropicOkHttpClient.builder()
    .apiKey("your-api-key")
    .build();

MessageCreateParams params = MessageCreateParams.builder()
    .model("claude-opus-5-6")
    .maxTokens(16000L)
    .addUserMessage("What is the capital of France?")
    .build();

Message response = client.messages().create(params);
System.out.println(response.content());
```

**Comment 1, client.** `.apiKey(...)` on the builder is valid, but it is intended only for when a specific key has to be injected. Nothing here requires that, so please read credentials from the environment instead of hardcoding them.

**Comment 2, workspace.** Because the key is not tied to a single workspace, identify the workspace with the `anthropic-workspace-id` header. One builder chain covers both comments:

```java
AnthropicClient client = AnthropicOkHttpClient.builder()
    .fromEnv()
    .putHeader("anthropic-workspace-id", "wrkspc_...")
    .build();
```

**Comment 3, request.** This part is approved. The model, `maxTokens` and user message are set on the builder, and `client.messages().create(params)` is the right call. Confirm that `MessageCreateParams` and `Message` are imported from `com.anthropic.models.messages`, since `com.anthropic.models.beta.messages` defines a separate `MessageCreateParams` for `client.beta().messages()`.

**Comment 4, output.** `response.content()` holds content blocks, and the goal is to print Claude's text. Stream the blocks, keep the text ones and print each:

```java
response.content().stream()
    .flatMap(block -> block.text().stream())
    .forEach(textBlock -> System.out.println(textBlock.text()));
```